**Q: Auditing our integration. Am I right that the analytics endpoints whose paths end in `_report` are the ones flagged Legacy?**

A: Correct. Under `/v1/organizations/analytics`, Anthropic's reference for the Claude API's beta Organization endpoints marks four endpoints "[Legacy]", and each covers a date range:

```
GET /v1/organizations/analytics/usage_report
GET /v1/organizations/analytics/user_usage_report
GET /v1/organizations/analytics/cost_report
GET /v1/organizations/analytics/user_cost_report
```

`usage_report` is Get Token Usage Over Time and returns token usage over time. `user_usage_report` is Get Per-User Token Usage and returns token usage for each user. `cost_report` is Get Cost Over Time and returns cost in USD over time. `user_cost_report` is Get Per-User Cost and returns each user's cost in USD.